A translation instructor prefers grading tangible work, a text he can read and mark up. He worries that a finished product tells him nothing about how well a student works with AI.

Outcome-based assignments, described in Claude Academy's Teaching AI Fluency course, suit his preference. According to the lesson "Designing assignments for AI Fluency," these assignments focus on products but reveal collaboration skills. The lesson offers two examples: improving AI outputs and comparing different AI systems. In his class, the first could mean students take an AI-generated translation and improve it. The second could mean students give the same passage to different AI systems and compare the results. Either way he still receives a product to grade, and that product reveals the student's skill at collaborating with AI. Outcome-based work can also be combined with process-based or reflection-based components.